**Is there a Claude API endpoint that breaks down token usage by user? I want to see how many tokens each person in our organization consumed over a stretch of dates, but I'm not sure what it's called.**

Yes. Anthropic calls it the User Usage Report, and the operation is titled "Get Per-User Token Usage." It sits among the beta organization analytics endpoints of the Claude API and is called with a GET request:

```
GET /v1/organizations/analytics/user_usage_report
```

The endpoint returns token usage for each user across a date range, which matches what you describe. Before building on it, note its status: the API reference labels it [Legacy], describing it as "[Legacy] Get per-user token usage across a date range."